A translation agency runs two Google Kubernetes Engine (GKE) clusters, one Autopilot and one Standard. Its engineer is writing a `cma-values.yaml` file for each so that the `cma-sandboxes` Helm chart can host Claude Managed Agents (beta) sandboxes, and he doesn't know which DNS line belongs in which file.

Autopilot clusters use Cloud DNS for GKE. Any cluster on Cloud DNS, whether or not it also runs NodeLocal DNSCache, takes this top-level setting:

```yaml
gke: {dns: cloudDns}
```

For the Standard cluster, he opens its page in the Google Cloud console and reads the **DNS provider** field. If it shows Cloud DNS, the same line applies. If the cluster uses kube-dns and doesn't run NodeLocal DNSCache, he can leave the `gke` setting out. A kube-dns cluster with the cache needs a different value, `nodeLocalCache`.